**Why a denied token exchange doesn't say what went wrong**

A workload that trades its identity provider's JWT for an Anthropic token, and is denied, gets no explanation in the reply. Claude Platform's Workload Identity Federation withholds the cause deliberately and records it on the attempt's entry in the Claude Console's authentication history. What the caller of `POST /v1/oauth/token` sees is HTTP status `401`, the error type `authentication_error`, and a message that never varies: `Authentication failed`.